The `members` sub-resource of a Claude Enterprise (claude.ai) group holds its roster in the Admin API and supports three requests:

```
GET    /v1/organizations/rbac_groups/{rbac_group_id}/members
POST   /v1/organizations/rbac_groups/{rbac_group_id}/members
DELETE /v1/organizations/rbac_groups/{rbac_group_id}/members/{user_id}
```

In order, they read the group's members, add a member and remove one. Only the removal puts the user ID in the path. Groups are not available to Claude Console (Claude Platform) organizations.